# Where conversations go in a Claude Desktop deployment run from the Enterprise Admin Console

An organization that manages Claude Desktop with the Enterprise Admin Console deals with two parties. One is the inference provider, the service that answers the app's model requests. The other is Anthropic, which holds the user list and the settings that administrators save. Anthropic also holds token and session counts from users' apps if the organization turns on usage analytics. Prompts, responses, and files go to the inference provider, the same as in a deployment configured with MDM or a bootstrap server.

Each user receives a Claude account for two purposes only: signing in and receiving settings. The app never passes Claude account credentials or tokens to the provider, and Anthropic doesn't hold the tokens that users get from signing in to the provider.

Whether Anthropic stores prompts, model responses, and tool inputs and outputs depends on the provider:

- **Microsoft Foundry:** Anthropic operates the Claude models and handles conversation data as an independent processor for Microsoft.
- **Claude Platform on AWS:** conversations are sent to Anthropic.
- **Claude Models on Google Cloud (Anthropic managed):** conversations are sent to Anthropic.

Tool calls travel to the connectors that the organization configures. One connector has its own path: Anthropic hosts the remote Microsoft 365 connector, so if an organization configures it, that connector's tool inputs and outputs pass through Anthropic's infrastructure.

Conversation history, projects, memory, and uploaded files stay on the user's device, and Anthropic doesn't store them. Staying on the device doesn't keep their content out of model requests, though. Anything that Claude reads becomes part of the conversation, and the conversation goes to the inference provider.